**Stopping a compromised tenant from using another tenant's outbound policy**

Suppose one tenant in a shared agent container is compromised. If it can send traffic under a second tenant's outbound policy, it has a route for exfiltrating data. A multi-tenant Claude Agent SDK deployment closes that route at its proxy by treating each tenant's outbound traffic separately, for instance with its own domain allowlist, its own credentials or its own outbound IP. These controls are the deployment's per-tenant egress rules.